**`message.content[-1].text` after a tool runner loop**

`message.content[-1].text` reads the text of the last item in a Claude message's `content`. The Claude Cookbook compaction tutorial of November 24, 2025 applies it once iteration over the Anthropic Python SDK's beta tool runner has ended. At that point the loop variable `message` still refers to the last message the runner yielded, so the expression prints Claude's final response for the whole task.

```python
# runner comes from client.beta.messages.tool_runner(...)
for message in runner:
    ...

print(message.content[-1].text)
```